A company's own conventions take priority over a stock form when Claude drafts a unanimous written consent for a board or committee. The instruction reads: "Use the house format. The structure below is the standard — adapt to match the precedent or seed format exactly." A precedent is a prior consent found in the company's repository, and a seed is a sample consent supplied for format. The instruction and the standard template that follows it sit in Step 3 of the `/written-consent` skill in Anthropic's claude-for-legal corporate-legal plugin.